**Four questions a Bedrock user tends to ask about Claude Platform on AWS**

*Our logs show traffic to `aws-external-anthropic`. Is that Amazon Bedrock?*

No. That name belongs to Claude Platform on AWS, the Anthropic-operated service that uses AWS authentication, AWS IAM access control and AWS Marketplace billing. Its URLs have the form `https://aws-external-anthropic.{region}.api.aws/v1/...`, and each request carries a SigV4 signature made for the service name `aws-external-anthropic`. Bedrock is a separate, partner-operated service run by AWS, and the two coexist.

*We never set a region for `AnthropicBedrock`. Can we skip it here too?*

You cannot. `AnthropicBedrock` falls back to `us-east-1`, but the Claude Platform on AWS client has no such default. Set `AWS_REGION` or pass the region to the constructor.

*Which model string goes in the request?*

Use the same string that the first-party Claude API takes, such as `claude-opus-5-6` or `claude-sonnet-5-6`. The `anthropic.` prefix is a Bedrock convention and must be left off.

*Does the feature subset that we know from Bedrock apply?*

It does not. Treat Claude Platform on AWS as the first-party API: Anthropic operates it with same-day parity, apart from per-feature exceptions that are tracked in Anthropic's platform availability listing. For Managed Agents there are exactly three differences. A session can run with no user events for at most 6 hours before it needs reauthentication. Sessions on self-hosted environments cannot attach memory stores. Self-hosted workers also authenticate differently, using AWS credentials in place of Console-generated environment keys.